**Showing the writer everything it already tried**

Gabriel runs marketing for a bicycle repair chain and scripted a slogan generator in Python. On each retry his script sends Claude only the reviewer's last comment, so the writing call never sees which slogans were already turned down.

The Claude Cookbook's evaluator-optimizer loop (December 2024), where one LLM call generates and another evaluates, builds a fuller retry context. That context lists every previous attempt, held in a list called `memory`, and then adds the latest feedback from the evaluator:

```python
context = "\n".join(
    ["Previous attempts:", *[f"- {m}" for m in memory], f"\nFeedback: {feedback}"]
)

thoughts, result = generate(generator_prompt, task, context)
memory.append(result)
```

Each earlier result appears as a line starting with a dash under the heading "Previous attempts:". The attempts accumulate from round to round, while only the most recent feedback is included. Gabriel can copy this structure so every retry carries the complete list of slogans.